Crunched, an AI Excel analyst for finance and consulting power users, evaluated multiple large language models (LLMs) before choosing Claude. It needed a foundation able to handle workbooks with 50+ tabs and thousands of formulas while staying accurate on finance calculations such as discounted cash flow (DCF) and leveraged buyout (LBO) modeling. Anthropic's case study says Crunched picked Claude for its speed, its accuracy on quantitative tasks and its reliable performance on complex, multi-step financial modeling workflows.